Valuation needs a financial model, charts draw on earlier results, and a final report needs everything before it. Those dependencies shape the task order of initiating-coverage, a skill in the equity-research plugin of Anthropic's financial-services repository. Valuation Analysis (Task 3) depends on Financial Modeling (Task 2); Chart Generation (Task 4) is shown in the execution order as depending on Tasks 2 and 3; Report Assembly (Task 5) depends on every earlier output. Each of these three has to check its inputs first. Only Company Research (Task 1) and Financial Modeling stand alone, so either may come first.